`io.modelcontextprotocol/serverInfo` is the per-response field of the Model Context Protocol (MCP) 2026-07-28. It has type `Implementation` and carries the server name and version. Servers SHOULD include it in the `_meta` metadata of every result, unless specifically configured not to, so that they identify themselves without relying on prior connection state. The value is self-reported and the protocol does not verify it, so it SHOULD NOT be relied on for security decisions.

```json
"_meta": {
  "io.modelcontextprotocol/serverInfo": {
    "name": "ExampleServer",
    "version": "1.0.0"
  }
}
```